The Conviso MCP Server gives Model Context Protocol (MCP) clients access to the Conviso Platform, and its Claude marketplace listing includes eight tools for tickets, requirements, applications and scans:

```
get_tickets
get_ticket
get_requirements
get_requirement
get_project_requirements
get_applications
get_application
get_scan_histories
```

Tickets and applications each have a plural and a singular tool. Requirements have that same pair and a third tool for project requirements, and scans have one tool, named for scan histories.